Owners may forward a report to their bank, and a guessed figure that looks believable would be a serious failure there. For that reason, missing data is shown as "n/a" together with the name of the system that returned nothing, and no number is made up to fill the gap. Claude follows this rule when running report-builder, a skill in Anthropic's Small Business plugin.